**Permission prompts in Claude for Android: what to check if they're missing**

Permission prompts in Claude for Android ask the user to approve access for features such as location or reading the calendar, with the choices Allow once, Always allow and Don't allow. When the prompts fail to appear, check that the app Claude needs permissions for is installed and set up on the phone. Next, open Settings > Apps > Claude to verify that Claude has the required permissions. Finally, make sure the Android OS is up to date.